`@filename` is the syntax for adding a file to a Claude Code conversation in the Code tab of the Claude desktop app. Type `@` followed by the file's name in the prompt box, and that specific file is pulled into the conversation. The reason to use it is quality: Claude produces better results the more context it has. The Code tab comes with Pro, Max, Ultra, Team, and Enterprise subscriptions.